On her first week at a new company, Mei is told by Claude Code that she can't alter the restrictions on Claude's shell commands. She has no idea whether her team's launch alias or the company's configuration is responsible, and she is about to start searching through config files by hand.

Claude Code has a quicker check. After `/sandbox`, the command for changing Bash sandboxing settings, stops with `Sandbox settings can't be changed here`, Mei runs:

```text
/status
```

She then reads the **Setting sources** line and fixes the source listed there. The error means that `sandbox.enabled`, `sandbox.autoAllowBashIfSandboxed`, or `sandbox.allowUnsandboxedCommands` is set in managed settings or with the `--settings` flag. If the line lists `Command line arguments`, she removes those keys from `--settings` and restarts Claude Code. If it lists `Enterprise managed settings`, the change belongs to an admin.